Because security review is the slowest part of bringing chat and Cowork together in Claude Enterprise, admins begin there, handing IT, security and procurement the admin setup guide and security best practices. An in-progress review of Cowork in the cloud still counts. Admins then check settings, run a small pilot group while the review continues, and finally extend access to the whole organization. These four stages make up the recommended rollout plan for unified Claude.